A laptop with Claude still signed in goes missing from a trade-show booth run by an elevator-maintenance software company. The engineering manager wants company Claude access to work only from company networks.

A Claude Enterprise organization has its own IP allowlist (beta) for this purpose. It permits access to the apps it covers only from specific IP ranges, so a stolen sign-in is much harder for an attacker to use. Owners and primary owners can set it up on the **Organization and access** page under **Organization settings** in claude.ai. The list applies to the whole organization, and owners are subject to it as well.

The block is limited to this organization. Someone outside the list can still sign in and use a personal account or another organization that they belong to.